Students using a homework-help service should get explanations, not answers copied from three well-known solution sites. The service's agent may read anything else on the web, though very long pages should be trimmed.

A block list fits this on a self-hosted Claude Managed Agents server. `web_tools.blocked_domains` (`CMA_WEB_TOOLS__BLOCKED_DOMAINS`) names domains that no agent can read through the web tools, `web_search` and `web_fetch`. The opposite approach is `web_tools.allowed_domains` (`CMA_WEB_TOOLS__ALLOWED_DOMAINS`), which names the only readable domains, with each entry covering its subdomains. An operator sets one list or the other, never both.

For the trimming, `web_tools.max_content_tokens` (`CMA_WEB_TOOLS__MAX_CONTENT_TOKENS`) caps how many tokens of one fetched page `web_fetch` returns to the model. It has no default. Setting any of these three also makes `web_tools.enabled` default to `true`.